Get Compliance Settings, an Admin API endpoint, reports whether the Compliance API is on for a Claude Console organization that is linked to a Claude Enterprise parent and has Enterprise Frontier Safeguards (EFS). Call it with the Console Admin API key created after the organization accepted the EFS and Enterprise Data Controls terms. When the API is on, `state.type` in the response is `enabled`. The same check is available in the Claude Console on the Compliance page at `platform.claude.com/data-controls/compliance`, where the **Compliance API** toggle is locked on.